**Do I have to call the proof endpoints on the Access Transparency transparency log, or can my verifier skip them? I like keeping dependencies small.**

You can skip them. The log (in beta, read through the Compliance API) offers two proof routes purely as conveniences. `GET /inclusion` hands back an inclusion proof, showing that one event sits at its position under a checkpoint, the signed statement that commits to the log's history. `GET /consistency` hands back a consistency proof running from a checkpoint you hold to the latest one.

Any proof can also be computed from the log's Merkle hash tiles. If you do call the endpoints, you still aren't trusting them: check the hashes they return against a signed checkpoint before accepting the result.